Someone who holds calls on Google Meet, Zoom or Microsoft Teams may want to look through the transcripts of those calls while working in Claude. Searching that material, reading it and summarising it from within Claude, for both transcripts and summaries, is the job of a plugin in the Claude marketplace called Tactiq.